**Q: So I'm trying to pull together everything involving a coworker, and her stuff is scattered around chat, email and shared files. If I put her name in my query, where is Claude supposed to look when I use Anthropic's enterprise-search plugin?**

A: Across every source you have connected. When a query mentions a specific person, the plugin's search skill tells Claude to search for that person's messages, docs and mentions across all sources. That covers three kinds of material: messages from her, her documents, and places where she is mentioned. Sources are the tools connected over MCP, which commonly include chat, email, cloud storage, a project tracker, a CRM and a knowledge base. The skill is published in the anthropics/knowledge-work-plugins GitHub repository.